**I heard Zapier did something interesting with Claude Cowork. What did they hook it up to, and what came out?**

According to Anthropic's post of April 9, 2026, Zapier connected Claude Cowork to three sources: its org database, Slack and Jira. The goal was to surface engineering bottlenecks. Zapier got back a dashboard, team-by-team analyses and a prioritized roadmap. Anthropic added that the work spread inside Zapier, where Product and Design Ops then copied it for themselves.